The internal-investigation skill in the employment-legal plugin of Anthropic's claude-for-legal repository supplies four templates for a matter's sources checklist. The HR template (harassment, discrimination, retaliation), the financial misconduct template and the executive misconduct template have 11 items each, while the whistleblower template has 10. Every item has the same four fields, as the first HR item shows:

```yaml
sources:
  - id: 1
    source: "Complainant interview"
    status: open
    notes: ""
```